**Q: I have temporary AWS keys with a session token. On Claude Code's self-hosted Agent Proxy, the reference replaces the secret access key, so where does the session token go?**

It goes in the stored value. For an AWS SigV4 credential that uses a secret reference (`secret:<id>`, naming an entry in the proxy's secrets file), the value is the whole credential as one line of JSON, not the secret access key alone. The JSON has `access_key_id` and `secret_access_key`, plus `session_token` when the credential has one:

```json
{"access_key_id":"<access-key-id>","secret_access_key":"<secret-access-key>","session_token":"<session-token>"}
```

A SigV4 credential that contains a reference saves no session token itself, so any session token has to be in this JSON.